**Q: Running an MCP server with tasks in mind: how do I keep them from piling up and eating resources?**

SEP-1686, the Model Context Protocol Tasks proposal created 2025-10-20, lists resource management steps that receivers (the side executing tasks) SHOULD take.

Enforce a limit on concurrent tasks per requestor. Enforce a maximum `keepAlive`, the time in milliseconds that results stay available after completion, to prevent indefinite retention. Document both the maximum concurrent tasks per requestor and the maximum supported `keepAlive` duration. Clean up expired tasks promptly to free resources, and implement monitoring and alerting for resource usage.

These recommendations come from the historical record of the experimental tasks feature in the `2025-11-25` specification. The draft specification moves tasks into the `io.modelcontextprotocol/tasks` extension (SEP-2663).